A support engineer files a dozen tickets a day and is tired of numbering them, typing her own name and re-picking the same project. She asks a developer friend what a tracker could fill in for her. He shows her the smart features in the Canopy build plan, which specifies a JIRA-like app in Anthropic's archived riv2025-long-horizon-coding-agent-demo repository. Canopy auto-generates the issue key, an issue's identifier, from the project key plus a counter; the first issue in a project keyed "MFP" appears as MFP-1. The reporter is set automatically to the current user. The create modal puts the cursor in the summary field and remembers the last used project. View preferences for sort, filter and group are remembered too, and dropdowns show recent items.